AI Fluency for Scientists (beta) is a course on Claude Academy, Anthropic's learning site. It is described as a structured program that teaches learners how to approach their work in an AI-fluent way. The course contains 40 lessons and takes about 3 hours in total. It is labeled beta, and finishing it does not earn a completion badge.